Noor set up test laptops for a biotech lab and locked Claude Desktop to the lab's third-party (3P) setup. On first launch, the Claude.ai sign-in screen opened anyway. Her profile contained the lock but no provider details, which she had planned to add later.

The value `3p` of `deploymentMode` (since version 4.16336.0, set in an MDM profile or the local configuration file) keeps the app on the connection that the configuration names, with no Claude.ai sign-in. When the configuration names no connection, Claude.ai sign-in opens. To block it, Noor must name a connection in the configuration alongside this setting:

```json
{ "deploymentMode": "3p" }
```

She should also proofread the value on other profiles. Claude Desktop counts a misspelled `deploymentMode` value as `3p`, so a typo in a profile meant to say `1p` or `any` produces third-party-only behavior.